The `block_binding` object belongs inside `thinking`, beside any `display` setting, and lets a Claude Opus 5.6 request survive an edit that can't be avoided. With the value below, the API drops thinking blocks that fail the prefix check, the test for changes to earlier `system`, `tools` or messages.

```json
{
  "thinking": {
    "type": "adaptive",
    "block_binding": { "prefix_mismatch_behavior": "drop_block" }
  }
}
```

It needs the header `anthropic-beta: thinking-binding-controls-2026-08-01`. Put the header and the field on each remaining request in the conversation, not just the first. Use it as a stopgap, since dropping blocks can raise output tokens.